Planning next year's headcount, an engineering director asks how small a group could maintain many narrow AI components at the same time. Rocket Money's Rowan team offers one data point: about 23 people, 10 of them engineers. Rowan is the company's financial agent, built on Claude from subagents that each do exactly one thing. The team writes its code with Claude Code, using primarily Opus, with Fable in the mix as well. Its monthly commits climbed from 11 in December 2025 to 128 in July 2026, and that velocity lets the group own and improve many specialized subagents at once. It has also given the team capacity to expand what Rowan can do.